In a maths tutoring app, most turns are light chat and a few are hard proofs. The developer runs two separate conversations, one tuned for deep work and one for quick replies, and copies history between them. The app uses Claude Models on Google Cloud (Anthropic managed), which Anthropic operates.

Per-message `effort` fits this case. The effort setting goes in the `output_config` of a system message, so it can be set within one conversation. The feature is in beta, under the name `mid-conversation-output-config-2026-07-01`.

On Claude Models on Google Cloud (Anthropic managed), the beta covers Claude Fable 5.2, Claude Mythos 5.2, Claude Fable 5.1, Claude Mythos 5.1, Claude Opus 5.6, Claude Opus 5.5, Claude Opus 5, Claude Sonnet 5.6, Claude Sonnet 5.5 and Claude Haiku 5.5. The tutoring app needs one of these ten models to drop its two-conversation workaround.